Web fetch works in four steps once it is added to a Claude API request with a supported model such as `claude-opus-5-6`. First, Claude determines when to fetch from the prompt and the available URLs. Second, the API retrieves the full text content at the URL. Third, if the target is a PDF, the API returns it as base64-encoded data and handles it like a directly attached PDF document. Fourth, Claude analyzes the content and responds, optionally with citations.